Carta Healthcare runs a clinical abstraction platform and uses Claude to power it. Anthropic's guide "The Founder's Playbook: Building an AI-Native Startup" includes the company among its founder stories and gives two figures for the platform: it processes 22,000 surgical cases per year, and it reduces data abstraction time by 66%.